Somebody has to look after containers, run the scripts and pass tool calls securely between the sandbox and the application when Claude calls tools from code. One option hands all of that to Anthropic. The developer gets a sandbox that is safe and secure without extra work, along with an opinionated Python environment and instructions tuned for Claude. That option is Anthropic-managed execution, the version of programmatic tool calling that Claude Platform offers on supported models (Claude Fable 5.2 among them) through code execution tool version `code_execution_20260120` or later.